For requests that provide at least one tool, five Claude models fall within one token of each other in tool use system prompt size, the overhead the Claude API inserts to enable tools. The pair 496 (`tool_choice` of `auto` or `none`) and 588 (`any` or `tool`) covers Claude Haiku 4.5, Claude Opus 4.5 and Claude Sonnet 4.5, the last being retired except on Amazon Bedrock (bedrock-runtime). The pair 497 and 589 covers Claude Sonnet 4.6 and Claude Opus 4.6.